**Q: My reading of StockPilot's reorder-policy skill is that transfer and reorder aren't mutually exclusive, and the agent can do both for one shortage. True?**

True. The skill, in Anthropic's StockPilot workshop materials (`anthropics/cwc-workshops`), says to do both when the shortage is urgent and large: transfer a bridge quantity from another warehouse now, and place a purchase order for the remainder. It says to reorder rather than transfer when no warehouse has surplus, when the quantity is large, or when supplier lead time is comparable to transfer lead time anyway. Whichever path is taken (transfer, reorder or both), Claude is told to state which one it chose and why.